**Q: Claude in Excel says "This model requires a data retention setting". Is that something I toggle in the add-in?**

The setting belongs to your cloud provider account. In the Claude for M365 Office add-ins (Excel, PowerPoint, Word, and Outlook) deployed through a third-party platform, this error means the provider refused the model you selected because of your account's data retention setting. The name differs by provider: Amazon Bedrock calls it the data retention mode, and Google Cloud Vertex AI calls it data sharing.

There are two fixes. You can choose another model in the add-in's model menu, or you can change the setting with your provider.